**An example of adding methods to a generated file in the Anthropic Python SDK**

Contributors who want to add their own method to a generated file in anthropic-sdk-python have an existing pattern to look at. The new method goes after the generated ones, and anything it imports from the hand-written `lib/` code is imported within the method body. CLAUDE.md, the repository's guide for contributors, regards additions like this as usually fine. The two methods it points to live in `resources/beta/environments/work.py` and are named `AsyncWork.poller` and `AsyncWork.worker`.